**Checking a `ref` before following it**

A `ref` in eval data, or an id used to form a filename, yields a path, and a custom eval or hillclimb page in the `claude-api` skill's tooling treats that path as untrusted. Before the build script reads, inlines or links it, the target must be a regular file resolving inside the flow directory. The inputs review uses a different boundary, the directory the inputs came from. Symlinks, `..`, absolute paths and URLs are all refused.